**User control in computer use**

Computer use in Claude Cowork and Claude Code, the feature through which Claude works directly on a user's screen, leaves two controls with the user. First, the user is able to stop Claude at any point. Second, Anthropic says that Claude always requests permission before it accesses a new application.